A green result from Anthropic's key check convinces an event-ticketing team that all is well, yet the workspace behind its refund bot still returns errors. The AWS key policy lists workspaces individually, and that one is missing.

The Admin API's validation call for a customer-managed encryption key, used after an `external_key.failed` or `external_key.recovered` organization webhook event (beta, Claude API), has three outcomes:

```http
POST /v1/organizations/external_keys/{external_key_id}/validate
```

- `status` is `failure` and the `error` message says to try again: follow the message, then validate again.
- `status` is `failure` with any other message: look for the fix in CMEK troubleshooting.
- `status` is `success`: check every workspace that uses the key.

The third case explains the refund bot. Validation tests at most one workspace, so the key management service can accept that one while refusing others.